**An uninstalled plugin under Needs attention**

A Claude Code user who opens `/plugin` and finds an uninstalled plugin under **Needs attention** on the **Installed** tab may be seeing the result of a marketplace cleanup. After an operator deletes a plugin from the catalog, Claude Code can uninstall it when a session starts: at user scope, plus project and local scope for the session's starting folder, but not for other folders. An install made solely through managed settings is left alone. The marketplace setting behind this behavior is `"forceRemoveDeletedPlugins": true`, placed at the top level of `marketplace.json`.